An IT administrator at a logistics firm manages the company's Claude Enterprise plan. She has never made a choice about Claude's spreadsheet feature and wants to know whether it will appear for employees if she does nothing.

The feature is Claude Sheets, in which Claude builds an editable spreadsheet with tabs and formulas from a request in a chat. When Anthropic announced its general availability, it said that on Enterprise plans Claude Sheets would turn on by default on January 6 for eligible organizations that hadn't chosen a setting.

Two conditions therefore decide her case. Her organization must be eligible, and it must not have chosen a setting. She already knows that the second condition applies. For the first, she checks the Help Center, which lists which organizations can use Claude Sheets.